**Decision guide: MCP servers and plugins in Claude Code 2.1.84 and 2.1.85**

MCP servers give Claude Code external tools, and plugins extend it through marketplaces. Find the situation that matches yours.

**Several servers need request headers from a script.** Write one `headersHelper` script. From 2.1.85, the script receives two environment variables that identify the server it is being run for:

```
CLAUDE_CODE_MCP_SERVER_NAME
CLAUDE_CODE_MCP_SERVER_URL
```

A single helper can therefore serve multiple servers.

**A server uses OAuth.** Expect Claude Code 2.1.85 and later to locate the authorization server through RFC 9728 Protected Resource Metadata discovery.

**A server has long tool descriptions.** Keep each tool description, and the server's instructions, within 2KB. Release 2.1.84 imposed that cap to stop OpenAPI-generated servers from bloating context.

**The same server is set up locally and as a claude.ai connector.** Edit the local config when you want a change to apply. Since 2.1.84 the two entries are deduplicated and the local one wins.

**A plugin does not show up in the marketplace.** Ask whether organization policy blocks it. Under 2.1.85, plugins blocked in `managed-settings.json` are hidden from marketplace views, and they can be neither installed nor enabled.

**You administer a team or enterprise and want to name the permitted channel plugins.** Use the `allowedChannelPlugins` managed setting, available from 2.1.84, to define the allowlist.